Two worked examples accompany Anthropic's documentation on thinking, the Claude Platform feature in which Claude reasons through a problem before it answers. The first, "Streaming thinking summaries", shows a summary of Claude's thinking as it arrives and then the answer. The second, "Build an agent that thinks across tool calls", has the developer build a small inventory agent that reasons between tool calls and keeps its reasoning from one turn to the next. One example concerns what a user sees in a stream, and the other concerns thinking together with tool use.